Every Monday a help desk technician at a media company onboards new editors. He checks who is already in the editors' access group and then adds the newcomers, and a teammate is turning that routine into a Go program.

Group membership has its own beta service in the Anthropic Go SDK, under RBAC (role-based access control) groups. `client.Beta.Organization.RBACGroups.Members.List` sends GET /v1/organizations/rbac_groups/{rbac_group_id}/members and returns a `*pagination.PageCursor[anthropic.BetaRBACGroupMember]`. `client.Beta.Organization.RBACGroups.Members.Add` sends POST to that same path and returns a `*anthropic.BetaRBACGroupMember`.

```go
// client: the SDK client; ctx: a context.Context
// query: anthropic.BetaOrganizationRBACGroupMemberListParams
page, err := client.Beta.Organization.RBACGroups.Members.List(ctx, rbacGroupID, query)

// body: anthropic.BetaOrganizationRBACGroupMemberAddParams
member, err := client.Beta.Organization.RBACGroups.Members.Add(ctx, rbacGroupID, body)
```

In both calls the string after the context is the group's ID, `rbacGroupID`, and an `error` is returned alongside the result.